The k12-lesson-differentiation skill, from Anthropic's anthropics/k12-teacher-skills repository, warns that a fetched link lands in the conversation whole. A document bigger than one lesson, such as a module or unit teacher edition, will therefore not fit. When a teacher's link points at such a document, Claude is told to work from what the request itself says about the lesson and to confirm the specifics with the teacher. According to the skill, topic, grade and standard carry enough to build from.